Two agents work for a catering business. One opens clients' emailed event briefs and runs shell commands that use the booking system's key. The other searches the web for ingredient prices and rewrites menu cost records.

Each combines outside text with a powerful tool, and Claude Managed Agents (beta) has a recommended fix for both pairings.

**Tickets, emails or uploads, plus `bash` with a credential.** Replace `bash` with a custom tool that does one thing, such as creating a booking. The application runs custom tools itself. If `bash` has to stay, give it the `always_ask` permission policy so that a person approves each call.

**Webpages or search results, plus writing files or changing records.** Turn off `web_fetch` and `web_search`, or limit them to sites the business operates or trusts. For the pricing agent, that means `allowed_domains` on each web tool, naming trusted suppliers.